The last item in the `messages` array deserves a check before Messages API code switches to Claude Haiku 5.5. When that item is an assistant turn holding the opening of a reply for the model to carry on, the request has to be restructured so that a user turn comes last, like this one:

```json
{ "role": "user", "content": "Write the product description." }
```

The pattern being retired is called assistant prefill, and the change holds for code coming from Claude Haiku 4.5, Claude Haiku 3.5, and Claude Haiku 3.